`input_transformations` is the Claude response field that reports replayed thinking blocks the API dropped. It appears only when the request carries the `thinking-binding-controls-2026-08-01` beta. Without that beta the field is absent and drops happen silently. An empty drop log consequently proves nothing about the conversation history: the beta name may simply never have reached the platform, for instance because it was sent as a header to Amazon Bedrock's InvokeModel API, which reads betas from the body's `anthropic_beta` array.